import-design-from-url is a tool in the Canva connector for Claude, and it imports a design from a URL. A companion tool, get-design-import-from-url-status, checks the status of such an import. The two are the import-related entries among the 17 tools that the connector's listing in the Claude marketplace on claude.com shows.